**A request stops short and names a hostname**

Priya, a marketing analyst, asks Claude in her team's Slack channel to pull numbers from a vendor's reporting API. Claude replies that the vendor's host was blocked and names it.

This is Claude Tag's network boundary, Agent Proxy, at work. In an Anthropic-hosted environment, Agent Proxy checks each outbound request it receives against three allow layers: a credential's allowed websites, an allowed domain entry, and the network access setting of the environment the sessions run on. A request goes through if any one layer allows it and no blocked domain stops it. When none of the three allows the host, the request is blocked, and Claude names the host in the thread so an admin can add it.

Priya passes that hostname to an admin. GitHub API requests and git operations are the exception: they use a separate GitHub proxy.